Birdwatchers ask a field-guide app where a species was spotted recently, and Claude looks online. Wide-ranging questions sometimes return before an answer, so the developer has been sending "please keep going" as a new user message.

The Claude Messages API has a defined way to continue. Server tools such as web search run in a server-side sampling loop with a default limit of 10 iterations per request, and reaching it can produce `stop_reason` `pause_turn`. Add the paused content unchanged as an assistant message, put no user message after it, and resend with the same tools. In Python:

```python
if response.stop_reason == "pause_turn":
    messages.append({"role": "assistant", "content": response.content})
    response = client.messages.create(
        model="claude-opus-5-6",
        max_tokens=4096,
        messages=messages,
        tools=[{"type": "web_search_20250305", "name": "web_search"}],
    )
```

If the paused response includes a `container`, send its ID back too. A request that enables Resumable Messages (beta) continues with its resumption token instead.